**`enableArtifact` and the Artifacts row in `/config`**

`enableArtifact`, the Claude Code setting that turns off the Artifact tool for publishing session output as a private claude.ai page, is seldom edited by hand. Claude Code writes it to the user settings when the **Artifacts** row in `/config` is turned off. That row is hidden whenever a source other than the user's own user settings keeps the tool off, because turning it on there would change nothing.